A developer at a furniture retailer is building a chatbot on Claude that answers delivery questions. She has spent two days rewording instructions and rereading replies, and she still cannot say whether today's version beats yesterday's.

Anthropic's prompt engineering guide for Claude assumes that three things exist before this kind of tuning starts. The first is a clear definition of the success criteria for the use case. The second is some way to test empirically against those criteria. The third is a first draft prompt to improve.

She has the draft but is missing the other two. For her chatbot, she could define success as stating the correct delivery window, then collect real customer questions and check each reply against that standard. With criteria, tests and a draft in hand, she meets the guide's starting conditions.